**The report builder with a single variant on disk**

The report builder for eval hill-climbing of a Claude-powered app has a full and a lite version, and it can be run on the flow directory as soon as the baseline finishes. When only one variant exists (just `baseline/`, or no `_state.json` yet), the full viewer offers the Evals and Transcripts tabs only. The Summary tab appears once there is a second variant to compare.